Multiagent orchestration in Claude Managed Agents (beta) is not eligible for zero data retention (ZDR), with one exception: self-hosted Managed Agents under Legacy ZDR. Sessions are stateful resources, and their transcripts persist until the developer deletes them. The feature is also not eligible for HIPAA, a status shared by all Managed Agents sub-features. The applicable endpoints are `/v1/agents`, `/v1/sessions` and `/v1/environments`.